**Questions and answers on the Compliance API's `SettingRetrieveResponse` object**

*Which call returns this object?*
The Claude Compliance API returns it from `GET /v1/compliance/organizations/{organization_id}/settings`.

*What fields does it have?*
There are four: `type`, `api_keys`, `organization_id` and `settings`. The optional `type` has the default value `"effective_organization_settings"`, `api_keys` is an array of objects, and `organization_id` is a string.

*Do all items in `settings` share one type?*
No. An item in the `settings` array can be one of many types, and Boolean, Integer and String are three of them.

*Does `settings` list everything that applies to the organization?*
It leaves out any setting that the organization's administrators are unable to change, such as one controlled by Anthropic policy or one the organization does not have available. Settings that report a compliance arrangement with Anthropic are the exception to that rule.

*What is an example of such an arrangement setting?*
API zero data retention is one. The response reports it for Claude Console organizations.

*Can a caller recover a key's secret from `api_keys`?*
That is not possible, because key secret values are never included. The array describes the Compliance API keys configured for the organization hierarchy.

*How are those keys ordered?*
They run from oldest to newest, ascending by creation time.